`400` with `credential_limit_exceeded` is the Claude Tag API's response to a request that adds a credential to a Bundle already holding 100. Every credential in the Bundle is part of that total, whether it came through the API or a person added it. A tally of only your own `POST /credentials` calls can therefore be below 100 when the error appears. `GET /credentials` returns the Bundle's credentials as a paginated list. The Claude Tag API is in beta and limited to Claude Enterprise organizations.